**Format and size of project document content in the Claude Compliance API**

Project document content in the Claude Compliance API is always plain text, so the MIME type reported for it never varies from `"text/plain"`. Its size is measured in bytes of the UTF-8 encoded content and is reported as a number. The format appears in the `mime_type` field and the byte count in the `size_bytes` field, both part of the `DocumentMetadataResponse` object that the project document `/metadata` endpoint returns.